A user who has archived an SSH remote session in Claude Desktop can still trigger the host's `WorktreeRemove` hook for it. That hook is able to delete the working folder created by the host's `WorktreeCreate` hook. On installs that don't use the Enterprise Admin Console, and with Claude Desktop at version 19.39161.0 or later, the way to do so is to click **Delete folder** and then confirm the action.